**Now that Mutiny can generate a branded deck in one go, what did its CTO say comes next?**

Proactive preparation, meaning Mutiny would generate the right materials before the sales rep even opens the app. In Anthropic's case study, CTO Nikhil Mathew linked this to single-pass generation: "Being able to one-shot assets in your visual language is what opens up the next level of automation." He described the plan as a future step: "The next piece is to actually create those for you automatically, so that they're just prepared for you when you need them."